**Q: To remove a whole paragraph as a tracked change in a .docx, wrapping all its runs in `<w:del>` is enough, isn't it?**

It's only half of the job. Anthropic's docx skill explains that deleting a paragraph outright takes a `<w:del>` around every run plus a deleted paragraph mark:

```xml
<w:pPr><w:rPr><w:del w:id=".." w:author=".." w:date=".."/></w:rPr></w:pPr>
```

By itself, that mark means "merge this paragraph into the next". Combined with the deleted runs, it removes the paragraph. Placement matters too: the `<w:del/>` element must come before the other children of the `<w:rPr>`, because the schema enforces their order.